Mei-Ling, a freelance mobile developer, is writing instructions for a routine hand-off at the end of each task. She wants the whole job done in one go, with no commentary and no extra actions, and she would like to see how Anthropic words such a demand for Claude Code.

The commit-push-pr command in the anthropics/claude-code repository closes with that kind of instruction. After listing its steps (a new branch if on main, a commit, a push and a pull request), it tells Claude:

"You have the capability to call multiple tools in a single response. You MUST do all of the above in a single message. Do not use any other tools or do anything else. Do not send any other text or messages besides these tool calls."

The first sentence states the ability that makes the single-message demand possible. The last two rule out other tools, other actions and any accompanying text.